Mei, a customer success manager, wants to check which of her customers might not sign again this quarter. A colleague at another company told her to install a sales add-on in Claude Cowork first, but her admin manages plugins and hasn't made it available. She assumes she must wait.

She doesn't have to. The Sales plugin, which ships with `/pipeline-review` and other account-health skills, is optional for a renewal risk audit in Claude Cowork. If an admin manages plugins and it isn't available yet, she skips that step, because the audit prompt works without it.

Mei points Cowork at her folder of renewal files and asks it to score every account renewing in the next 90 days red/yellow/green on product-usage trend, recent sentiment, and open exec commitments, and to explain the signal behind each score.